**What current Claude models are there besides Opus?**

*We're leaving Claude Opus 5.5 and might not pick Claude Opus 5.6. What else is current?*

Three other models are in the current lineup, each with a 1M-token context window and 128K max output on the synchronous Messages API:

| Model | Input / output per million tokens | Default effort (Claude API) | Reliable knowledge cutoff | Thinking |
| :-- | :-- | :-- | :-- | :-- |
| Claude Fable 5.2 | $8 / $40 | `high` | Jun 2026 | Adaptive (always on) |
| Claude Sonnet 5.6 | $2 / $10 | `medium` | Oct 2026 | Adaptive (always on) |
| Claude Haiku 5.5 | From $0.10 / $0.50 | `medium` | Jun 2026 | Adaptive |

Adaptive thinking means the model decides how much to think, steered by the effort parameter. Claude Haiku 5.5 is the one entry without the "always on" qualifier.